Ines is on call when the Android app for her company's sales team stops letting people into video meetings. The logs show a 401 status, and she needs to decide whether to wake the mobile developer or the server developer.

The fast decision tree in the Meeting SDK Android runbook, part of the partner-built Zoom plugin for Claude, maps symptoms to likely causes. For 401 or signature errors it points to three: backend signature claims, time skew, and an app credentials mismatch.

The runbook says the Meeting SDK signature/JWT is generated by the backend, so the server side is a sensible place for Ines to begin. She has the claims in the signature inspected, checks for time skew, meaning clocks that disagree, and confirms that the Meeting SDK app credentials, the Client ID and Secret, match.